Two conveniences come with the current, non-beta Claude Files API. Uploads can skip the content type on the file part and let the API detect it, and every file object reports `expires_at`, where `null` means the file doesn't expire. Requests in beta mode have neither: `Content-Type` must be set on the file part, and `expires_at` isn't returned. Beta mode is triggered by sending `anthropic-beta: files-api-2025-04-14`, so dropping that header gives you both.